A startup's lone backend developer has just put a research agent on a public web address. He asks whether anyone who finds the link could start sending it prompts.

In the Modal deployment from Anthropic's claude-cookbooks repository, the deploy script `modal_app.py` prints two lines: a `url:` line and a `token:` line. The tunnel URL is public, and for that reason the server requires the token as a bearer token on the messages endpoint, `POST /sessions/{session_id}/messages`. The only open endpoint is `/health`, the liveness check that returns `{"status": "ok"}`.

He should keep both printed values. The cookbook's example holds them in `$MODAL_URL` and `$MODAL_TOKEN` and sends the token in this header:

```bash
-H "Authorization: Bearer $MODAL_TOKEN"
```

Knowing the URL alone gives access to `/health` and not to the messages endpoint.